The "Starting Position Snapshot," an exercise in the Claude Academy course "AI Fluency for Creative Work," asks for three pieces of writing. First comes a gut stance: one unpolished paragraph on the learner's current relationship to AI in their creative work, such as curious, hostile, already using it, avoiding it or conflicted. Part I asks which concern resonates most (authenticity anxiety, dependence, settling for good enough, slop fatigue and guilt by association, or "What I do is worthless") and what experience or fear sits behind it. Part II is one sentence: "By the end of this course, I want to be able to..."